When an application built on the Zoom Video SDK for Windows stops with "The code execution cannot proceed because sdk.dll was not found.", the cause is that the SDK's DLLs are missing from the output directory. The files to copy there are `sdk.dll` and the many other DLLs stored with it. According to the build errors guide in the partner-built Zoom plugin (repository anthropics/knowledge-work-plugins), the expected project layout keeps all of them in `SDK/bin/`.